Flaky loads of the Zoom Video SDK for Web from its CDN can come from a network or ad blocker blocking the domain. The first remedy, says the `video-sdk/web` skill in the Zoom plugin for Claude, is allowlisting. Mirroring or self-hosting comes second and has two conditions: the use case must permit it, and the versions must stay in sync. A self-hosted copy can be fetched with curl and then loaded locally:

```bash
curl "https://source.zoom.us/videosdk/zoom-video-2.3.12.min.js" -o public/js/zoom-video-sdk.min.js
```

The domain to allowlist is `source.zoom.us`.